Before pointing a Claude coding agent at code that isn't trusted, a developer should narrow its reach by constraining the working directory and adding a command allowlist. Such limits are in the developer's hands because the application itself executes the agent's edits and shell commands, and so determines what is reachable. This holds for the Claude API pairing of the text editor tool and the bash tool, both of which are client-executed.